# Where the explanatory text goes in a JSON extraction request to Claude

A request for structured event listings has three spots where a developer might write guidance: the description next to the schema, a description inside the schema, and an instruction message. Through Anthropic's OpenAI SDK compatibility layer for testing Claude, these spots behave differently.

**Step 1: choose the accepted format.** Set `response_format` to `json_schema` with `strict: true`. Nothing else is accepted: `json_object`, `text` and any other value return a 400 error. The schema is subject to the JSON Schema limitations of structured outputs, Claude's feature for schema-shaped responses.

**Step 2: move the outer description.** Text in `response_format.json_schema.description` is ignored. Place it in a `description` inside `schema`, where a sentence such as "One public event with its date and venue" can accompany the definition.

**Step 3: account for hoisting.** Suppose the code appends a `developer` message, "Write dates as YYYY-MM-DD", right before the final user turn. The layer moves it. Every `system` and `developer` message is concatenated, with one `\n` between neighbors, into the top-level `system` field that precedes all messages. Both roles have their `content` fully supported and their `name` ignored. This relocation is one distinct difference from OpenAI, as most other inputs map directly onto Claude API parameters.

**Step 4: inspect the finish reason.** When a `response_format` request ends with `finish_reason: "length"`, the JSON can be cut short or absent. Discard it and resend with a higher `max_tokens` or `max_completion_tokens`. If it ends the same way again, stop resending and check that prompt and schema ask for the same keys and values.